**What comes back after rotating a session's repo token? Will it echo the token?**

*I'd like to know what to parse after updating a GitHub resource in Claude Managed Agents.*

You get the resource object. The example 200 response from Update Session Resource (`POST /v1/sessions/{session_id}/resources/{resource_id}`, Claude API, Managed Agents beta) for a GitHub repository is:

```json
{
  "id": "sesrsc_011CZkZCKr6eXym1gWMPdQiu",
  "created_at": "2026-03-15T10:00:00Z",
  "mount_path": "/workspace/example-repo",
  "type": "github_repository",
  "updated_at": "2026-03-15T10:00:00Z",
  "url": "https://github.com/example-org/example-repo",
  "checkout": {
    "name": "main",
    "type": "branch"
  }
}
```

It carries the resource's `id`, the `created_at` and `updated_at` timestamps, the `mount_path`, the repository `url`, and a nested `checkout` object, here naming the `main` branch. Note that `type` occurs twice: `github_repository` at the top level and `branch` inside `checkout`. The authorization token you sent does not appear in this example response.